While debugging a veterinary clinic's appointment assistant, a developer compares her hand-written HTTP request to Claude Managed Agents (beta) with one captured from the SDK. Hers carries the key in `x-api-key`, the SDK's carries it in `Authorization`, and she wonders which is wrong.

Both are valid. Every Managed Agents endpoint needs an API key and accepts it in either place. The SDK releases that send `anthropic-version: 2026-10-21` use the Bearer form, which explains the difference she saw. The `anthropic-version` header is required whichever form carries the key, and Managed Agents endpoints also need an `anthropic-beta` header.

Her request can stay as it is:

```
anthropic-version: 2026-10-21
x-api-key: <key>
anthropic-beta: managed-agents-2026-04-01
```

The SDK's equivalent is:

```
anthropic-version: 2026-10-21
Authorization: Bearer <key>
anthropic-beta: managed-agents-2026-04-01
```

Memory store endpoints take a different beta value, `agent-memory-2026-07-22`.